No thread events in the rail after an itinerary arrives means Anthropic's road trip planner quickstart never handed the plan to its reviewer agent. A small question can trigger the "skip the review" branch of the planner's prompt, so retry with a request for a full multi-day itinerary. The other explanation is an empty roster on the planner. A correct roster shows the reviewer's ID and version in the output of `ant beta:agents retrieve`:

```bash
ant beta:agents retrieve --agent-id "$(jq -r '.resources["./agents/roadtrip-planner.md"].id' claude-lock.json)" --transform multiagent
```